**Looking at a page with almost no parameters in browser use**

A picture of the viewport, the page's visible text, its console lines and its network requests can each be fetched with nothing more than an optional `tab_id`. In `browser_toolset_20260801`, the browser use tool that your application runs for Claude, those reads are `screenshot`, `get_page_text`, `read_console` and `read_network`. Searching for an element takes one extra value (`query`, on `find`), and magnifying an area takes another (`region`, on `zoom`). The console and network reads stay hidden from Claude until they are switched on:

```json
{
  "type": "browser_toolset_20260801",
  "configs": {
    "read_console": { "enabled": true },
    "read_network": { "enabled": true }
  }
}
```